A freelance developer has agreed to build a program that attends a client's Zoom meetings, and he wants to know which parts of the Zoom plugin for Claude (in anthropics/knowledge-work-plugins) he will lean on before he quotes the job.

The plugin's meeting-bots guide lists four skills. **meeting-sdk/linux** covers the visible bot join flow, raw recording and raw media access. **zoom-rest-api** covers meeting lookup, retrieval of the OBF or ZAK token the bot joins with, and optional cloud-recording settings. **zoom-webhooks** is optional and matters only if he wants to download a Zoom-managed cloud recording after the meeting. **zoom-rtms** is the alternative when invisible media access is needed instead of a visible participant bot.

For a bot that appears in the meeting and keeps its own recordings, he needs the first two. He adds zoom-webhooks if the client also wants Zoom's cloud recording files.